**`max_tokens`, `thinking` and history are managed for you**

`max_tokens` (`maxTokens` in Java and PHP, `MaxTokens` in C# and Go) and `thinking` (`Thinking` in C# and Go) are managed by Claude Managed Agents (beta), as is the conversation history, which the session stores server-side. None of the three needs a change when you move an agent to a new model. For background on how the new model behaves differently, consult that model's migration guide.